HTTP 400 and HTTP 404 point to different problems when they come from the Set Workspace Rate Limits endpoint of Claude Platform's Rate Limits API. A 400 means either that the request is invalid or that the target workspace is archived. A 404 means either that the workspace wasn't found or that `rate_limit_id`, the path parameter identifying the rate limit group, names a group the workspace can't use. An archived workspace thus falls under 400 and not 404. The endpoint belongs to the Admin API and isn't available on Claude Platform on AWS.